**Q: I sell to contractors, and I've always thought permit filings were overlooked as a lead source. Does Anthropic's lead-finder skill agree?**

It does. The lead-finder skill in Anthropic's Small Business plugin calls permit and license filings "the most underrated source for trades." It gives three reasons: the filings are public, they are dated, and a filing is itself a buying signal. When Claude researches trades and construction leads on the web, without Apollo connected, the skill points it to three places in all: contractor license databases, permit filings, and builder association rosters. Two of those three are the filing and licensing records that the skill singles out.